To get parseable data from supplier invoices, Hannah's bookkeeping tool uses a home-made trick. It writes the first characters of Claude's reply itself, an opening brace, so that the model continues in JSON. She is about to move the tool to a newer Claude model and wants to know what becomes of that trick.

The pattern is called assistant-message prefill. The `migrate` subcommand of the `claude-api` skill, which ships with Claude Code, includes prefill replacement: where applicable, it converts assistant-message prefill patterns to structured outputs, a Messages API feature.

Hannah runs it on the files that build her requests:

```text
/claude-api migrate apps/api.py and apps/worker.py to the latest Claude Opus model
```

The conversion happens only where structured outputs apply. The skill explains what it changes and why as it edits.